Telling live transcription which language is being spoken is an optional step in the Zoom Video SDK for Linux. An app that wants to do it fetches the choices with `getAvailableSpokenLanguages()`, makes sure the returned pointer is not null and the count is above zero, and reads an entry's ID with `getLTTLanguageID()`. The video-sdk/linux skill in the partner-built Zoom plugin then passes that ID to `setSpokenLanguage()` on the live transcription helper, named `ltt` below.

```cpp
IZoomVideoSDKLiveTranscriptionHelper* ltt = video_sdk_obj->getLiveTranscriptionHelper();
IVideoSDKVector<ILiveTranscriptionLanguage*>* languages = ltt->getAvailableSpokenLanguages();
if (languages && languages->GetCount() > 0) {
    ltt->setSpokenLanguage(languages->GetItem(0)->getLTTLanguageID());
}
```